For a plain-language explanation of an API's OAuth2 authorization flows, its token refresh cycles and the headers it requires, a developer can supply the vendor's documentation to an assistant and ask pointed questions about authentication. In "How to integrate APIs seamlessly," published October 27, 2025, Anthropic advises doing this by pasting the documentation into Claude.ai, where Claude explains each of those parts.